# Troubleshooting: Anthropic Sans doesn't load in an MCP App

**Symptom.** An MCP App (a widget that Claude renders in a sandboxed iframe) calls `applyHostFonts(ctx.styles.css.fonts)` from `@modelcontextprotocol/ext-apps`, where `ctx` is the host context received from Claude, yet the Anthropic Sans font files aren't loaded.

**Cause to check.** `applyHostFonts` injects the host's `@font-face` rules, and the files behind those rules are served from `https://assets.claude.ai`. They load only if the UI resource's Content Security Policy allowlist, `_meta.ui.csp`, names that origin under `resourceDomains`.

**Fix.** Add the origin to the resource contents returned through `registerAppResource` (TypeScript):

```ts
_meta: {
  ui: {
    prefersBorder: false,
    csp: { resourceDomains: ["https://assets.claude.ai"] },
  },
},
```

Resist adding further origins while debugging. An entry in `resourceDomains` also lands in the `script-src` and `style-src` directives, which means that an origin admitted for its fonts may serve executable code too. Only trusted origins belong in the array.

**Check the stylesheet next.** Body text should take its font and color from Claude's style variables, each followed by a fallback:

```css
body {
  font-family: var(--font-sans, system-ui, sans-serif);
  color: var(--color-text-primary, light-dark(#141413, #faf9f5));
}
```

**A case that isn't a bug.** Opened outside any host, the widget gets no style variables, so this rule renders text in `system-ui, sans-serif` with one of the two fallback colors. Fallbacks exist for that situation: they keep the widget legible when nothing supplies `--font-sans` or `--color-text-primary`.